A documentation generator uses an agent that only needs to read repositories. Its developer opened access to the code hosts and assumed that this meant downloads only, so nothing could be sent out.

That assumption is wrong for Claude Managed Agents (beta). A cloud environment, which configures the agent's sandbox, grants network access by host, not by operation. Once a host is allowed under `limited` networking, through `allowed_hosts` or through `allow_package_managers`, the sandbox can send it any request. Uploads are included: `git push` and package publishing can both go through, using any credential the command supplies.

Go's module services, such as `proxy.golang.org`, are the exception, since they accept only some `GET` and `HEAD` requests. For every other allowed host, including `github.com`, the developer should plan on writes being possible. Setting the `bash` tool's permission policy to `always_ask` or `auto` reduces the risk.